A 400 error on the on-demand compaction request sent by a Claude SDK tool runner (beta `compact-2026-09-04`) can come from the runner's output settings. When the cause is an output control, move to the latest version of your SDK: the runner is meant to drop `stop_sequences`, `output_config.format` and an `any` or `tool` type `tool_choice` from the summarization call, then restore them afterward. When the cause is a task budget, the fix is in your code, because the runner passes the budget through as is. Don't set `output_config.task_budget.remaining` (`outputConfig.taskBudget.remaining` in Java and PHP, `OutputConfig.TaskBudget.Remaining` in C# and Go).